A finance manager at a hotel group hears that IT is about to stop Claude from working on budget workbooks with a certain classification tag. Quarter close is next week, and he worries that his accountants will be locked out of their own spreadsheets.

They won't be. Blocking a Microsoft Purview sensitivity label in Claude Enterprise doesn't change anyone's access in Microsoft 365. The block governs Claude: once an Owner picks a label to block, Claude won't act on files and email with that label in the Microsoft 365 connector or in Claude for Excel, PowerPoint, Word, and Outlook. An accountant who could open a workbook before the block can still open it afterward. What changes for her is that the Claude add-in in Excel shows a message that Claude is unavailable for that document.